One teammate reports that cached messages stopped hitting after turn four. Another says that raising effort left Claude's thinking as it was. Both are using extended thinking on the Claude API, the mode with a fixed thinking budget, and both reports lead to one field. The first teammate altered a value that belongs to the cached prompt and has to stay identical throughout a conversation. The second adjusted effort when the budget is what governs thinking depth. That field is `budget_tokens`.